**Q: We just connected Slack to Claude Tag. I figured only people we've given Claude accounts can talk to it. Is that right?**

No, the default is wider than that. Once a Slack workspace is connected to Claude Tag, anyone in that workspace can invoke Claude in channels, and having a Claude account isn't required. A colleague who has never signed in to claude.ai can ask Claude for something in a channel just as an account holder can.

That stays true until an Owner narrows access. The setting an Owner uses depends on the plan: Team plans have **Restrict to your organization**, which applies outside Slack Connect channels, and Enterprise plans have **Restrict to roles with Claude Tag access**.